**Where to find help upgrading a v0.x Claude Code Action workflow**

Anyone with a GitHub workflow written for a v0.x release of Claude Code Action who wants to run v1.0 has a dedicated document for the upgrade. Its summary of the newer version has three parts: mode detection is intelligent, configuration is simplified, and backward compatibility is kept for most use cases. That document is titled "Migration Guide: v0.x to v1.0" and lives at `docs/migration-guide.md` in the `anthropics/claude-code-action` repository on GitHub.